A call-center automation engineer wants a single routine: give it a new agent's name and email, and get back a working account plus a first training session, with no one waiting on an email link.

The Zoom plugin's complete chained example, `provisionUserWithMeeting(userInfo, meetingInfo)`, runs those steps in order. It first gets an access token. It then creates a Licensed user (`type: 2`) with the `autoCreate` action, which makes a pre-activated account. Activation should be immediate, so it only polls when the status says otherwise:

```javascript
if (user.status !== 'active') {
  await waitForUserActivation(user.id, accessToken);
}
```

`waitForUserActivation` checks the user repeatedly until it is active. Finally it creates the meeting for that user. The example illustrates skill chaining in the plugin: the zoom-rest-api skill is used once for users and then again for meetings.